Two certificates with two destinations come out of the quickstart for MCP tunnels, a research preview on Claude Platform. The developer's own certificate authority (CA) has `data/ca.crt`, which is uploaded or pasted into the Claude Console. The server certificate signed by that CA is referenced in the proxy config as `/data/tls.crt`, together with its key `/data/tls.key`. With that signed certificate the proxy terminates the tunnel's inner TLS.